A librarian, Tomas, lists what he would like an AI application to do with the library's catalogue: renew loans, read book records, and follow the library's usual format for reading recommendations. His volunteer developer asks how to sort this mixed list into something buildable.

The Model Context Protocol (MCP) sorts it with primitives. Primitives define what MCP clients and servers can offer one another, namely the kinds of contextual information shared with an AI application and the range of actions that can be carried out.

An MCP server can expose three core primitives. Tools are executable functions that perform actions, so renewing a loan becomes a tool. Resources are data sources that supply context, which suits the book records. Prompts are reusable templates that structure interactions with a language model, which suits the recommendation format. The developer builds one MCP server that exposes all three.